`adata.obsm["protein_expression"]` is where the scvi-tools troubleshooting guide in Anthropic's bio-research plugin looks when checking CITE-seq protein data for totalVI. If the values are raw counts, the minimum should be 0 and every value should be an integer.

```python
protein = adata.obsm["protein_expression"]
print(f"Min value: {protein.min()}")  # Should be 0 if raw counts
print(f"Contains integers: {np.allclose(protein, protein.astype(int))}")
```

For data imported from Seurat, the guide says to export the counts slot and not the data slot, for example with `GetAssayData(seurat_obj, assay = "ADT", slot = "counts")`.